A business school lecturer is preparing a class on whether a supplier's values ever influence a technology purchase, and she needs a named executive who said they did. Joel Hron, CTO at Thomson Reuters, is one. In Anthropic's case study on Thomson Reuters' use of Claude in Amazon Bedrock, he said: "What drew me to Anthropic early on was their stance on safety and ethics—that really aligned with our core ideologies."

The case study presents this alignment on safety as the first of three key factors behind Thomson Reuters' choice. The other two were Claude consistently meeting the company's rigorous standards and the enterprise advantages of Amazon Bedrock. For the class, the lecturer can present safety and ethics as what attracted Hron early on, alongside the extensive evaluation that preceded the selection of Claude.